Samsara MCP, the Claude marketplace plugin for working with a Samsara account, covers the movement side of fleet operations. Its listing says that users can follow dispatch and routes, nearby assets, travel time, shipments, detention and dwell. These subjects are tracked by asking Claude, which answers from the account's live Samsara data instead of from exported files or spreadsheets.